Function is the lab testing service behind the Function Health connector for Claude. It includes 160+ lab tests per year, which monitor 1,000+ diseases and help uncover possible causes of unexplained symptoms. The tests cover the heart, hormones, thyroid, liver, kidneys, toxins, nutrients, inflammation, autoimmunity, immunity and more. Members can view a summary of their results in Claude through the connector.